Who signs, and where? A backend developer at a gym-scheduling platform has been assigned the ticket "accept Anthropic's no-retention agreement" and has searched the usual settings screens without finding it.

The agreement is the **Platform Zero Data Retention terms**, and it is found under **Programs** in Anthropic's Verification Portal. Accepting it is an admin's job: specifically, an admin of the organization that creates the platform's user profiles, which are needed for each end customer marked as eligible for zero data retention (ZDR). Unless the developer holds that role, the ticket should be reassigned to an admin of that organization. The way into the portal depends on where the organization is: the Claude API, Claude Platform on AWS, or Claude Models on Google Cloud (Anthropic managed). The admin should read about separating eligible traffic first, because early acceptance can give ZDR to ineligible gyms.